Nadia, a data journalist, is moving her work to a Debian laptop. She likes to speak her notes aloud instead of typing, and before switching she wants to know which of Claude's installed-app features will be there.

In the Claude Desktop for Linux beta, most features are available. Claude Code, Claude Cowork, and Chat are all included at launch.

Two are missing. Computer Use is not yet available on Linux, and Anthropic says it is coming soon. Dictation is also not available in this release, which is the gap that affects Nadia's spoken notes.

Plan limits also matter: Chat is available on all plans including Free, while Claude Code and Claude Cowork are available on Pro, Max, Ultra, Team, and Enterprise.